**Q: I just uploaded a custom skill with the Anthropic Python SDK and got an object back. What's on it, and which piece do I need to keep so Claude can use the skill later?**

Keep `skill.id`. That value is what you pass as `skill_id` when you attach the skill to a message request. The Claude Cookbook custom Skills tutorial (October 15, 2025) reads five fields from the object returned by `client.skills.create`: `id`, `display_name`, `latest_version_id`, `created_at` and `source`.

```python
from anthropic.lib import files_from_dir

skill = client.skills.create(
    display_name="My Skill",
    files=files_from_dir("path/to/skill")
)

print(skill.id, skill.display_name, skill.latest_version_id,
      skill.created_at, skill.source)

container = {
    "skills": [{"type": "custom", "skill_id": skill.id, "version": "latest"}]
}
```

The `container` dictionary is then passed to `client.beta.messages.create`, where it identifies the skill by its ID and not by its display name.